`client.files.upload()` in the Anthropic Python SDK (0.124.0 or later, no beta header) stores a file in the Claude Files API. Its `file` argument can be a `(filename, content, content_type)` tuple, a `pathlib.Path` or other `PathLike`, or an open binary file object.

```python
uploaded = client.files.upload(
    file=("report.pdf", open("report.pdf", "rb"), "application/pdf"),
)
# or: client.files.upload(file=Path("report.pdf"))
# or: client.files.upload(file=open("report.pdf", "rb"))
print(uploaded.id, uploaded.size_bytes)
```

On the returned object, `id` is the file ID and `size_bytes` is the size in bytes.